Sorting failures by cause is a `match` away for Rust programs that call the Claude API. The API may answer with an error, a rate limit being one case, or a response may arrive that doesn't fit the expected type. The beta Anthropic Rust SDK reports both through `CallError`, using `CallError::Api` for the former and `CallError::Decode` for the latter. A guard comparing `error.kind()` with `ApiErrorKind::RateLimit` singles out rate limits.

```rust
match client.messages().create(params).await {
    Ok(message) => println!("{}", message.text()),
    Err(CallError::Api(error)) if error.kind() == ApiErrorKind::RateLimit => {
        eprintln!("Rate limited: {error}");
    }
    Err(CallError::Decode(error)) => eprintln!("{error}"),
    Err(error) => return Err(error.into()),
}
```